**Q: Security wants "no static secrets" for any new service. Does that rule out pulling Claude spend data automatically? As far as I know, admin endpoints need an Admin API key.**

An Admin API key is only one way in. If yours is a Claude Console organization, create a Workload Identity Federation rule with the `org:admin` scope. The service then receives short-lived tokens and uses them to call the Usage and Cost Analytics API (beta), so no long-lived key exists that could leak.

In a direct HTTP request, the token goes in an `authorization: Bearer` header in place of `x-api-key`. With the SDK or the `ant` CLI, put it in `ANTHROPIC_AUTH_TOKEN` and unset `ANTHROPIC_API_KEY`, since the key is used when both are set.